Seeing a stream stop at a refusal while backup models are still waiting does not have to mean the list was configured wrongly. Some refusals lack the one thing that Claude Platform's beta client-side fallback middleware, which retries refused requests on listed models, requires before it can keep a stream going. Exactly which refusals fall into this group depends on the SDK in use. The missing piece is a credit token.